**Which 400 error codes can Download File return?**

*I already handle `file_not_downloadable`. Is that the only 400-level code on the Claude API's file content endpoint, or should my switch statement cover more?*

Four more codes come with HTTP status 400 on the Download File endpoint (`GET /v1/files/{file_id}/content`):

- `claude_code_key_creator_not_member`
- `cmek_key_disabled`
- `cmek_key_network_blocked`
- `organization_on_hold`

Together with `file_not_downloadable`, that makes five codes sharing status 400. Each one appears as the value of `error.details.error_code` in the response body, so switch on that field. The endpoint's one remaining specific code, `file_expired`, uses HTTP status 404. Include a default case as well, because the general HTTP errors that any Claude API method can return are also possible here.